**Q: A coworker told me CodeRabbit found that AI-written code has about 1.7 times the issues of human code. Did I hear that right, and what was behind it?**

You heard it correctly. The figure appears on the claude.com page for the webinar "Plan First, Ship Faster: How CodeRabbit Built Agent Orchestration on Claude." According to that page, CodeRabbit saw across millions of code reviews that AI-generated code produced 1.7x more issues than human-written code. The page also gives a cause: most of those issues traced back to misalignment between what the developer meant and what the agent built. The number is CodeRabbit's own observation from its reviews, and that misalignment is the problem its orchestration layer on Claude was built to solve.